**`initial_events.user_define_outcome.rubric`**

`rubric`, under `initial_events.user_define_outcome` in the Anthropic Terraform provider's `anthropic_beta_deployment` data source, states how to grade the outcome that the agent is asked to produce. It is either text or a file reference. For a file, `rubric.file.file_id` holds the ID of the rubric file. For text, `rubric.text.content` holds the rubric content. Both are read-only strings.

```text
initial_events.user_define_outcome.rubric.file.file_id   (String)
initial_events.user_define_outcome.rubric.text.content   (String)
```